# Troubleshooting: a client can't work with your Kotlin STDIO MCP server

**Applies to:** Model Context Protocol (MCP) servers that follow the quickstart weather server, use the MCP Kotlin SDK, and communicate over STDIO (standard input and output).

**Check 1: protocol version.** The quickstart server speaks MCP protocol version 2025-11-25, which is what the latest stable Kotlin SDK release supports. A client that also supports 2025-11-25 can connect. One that supports only 2026-07-28 cannot, so find out which versions your client handles before you change code.

**Check 2: stray writes to stdout.** Search the project for `println(`. By default that call writes to standard output, and in a STDIO-based server this corrupts the JSON-RPC messages and breaks the server. Remove every occurrence. For diagnostics, switch to a logging library whose output goes to stderr or to files.

**Check 3: capabilities and order.** Compare your setup with the quickstart, which declares the tools capability when it constructs the server:

```kotlin
val server = Server(
    Implementation(name = "weather", version = "1.0.0"),
    ServerOptions(
        capabilities = ServerCapabilities(tools = ServerCapabilities.Tools(listChanged = true)),
    ),
)
```

Tools, the functions that an LLM can call with user approval, are registered directly after this statement and ahead of creating the transport.

**Check 4: lifetime.** The quickstart server stays up until its session closes by means of this block, where `transport` is the STDIO transport:

```kotlin
runBlocking {
    val session = server.createSession(transport)
    val done = Job()
    session.onClose { done.complete() }
    done.join()
}
```

Confirm that `done.join()` is present and that `done.complete()` is called from `onClose`.